An analyst at an investment firm is writing a vendor note. She needs a figure for the scale of the portfolio data platform her team uses, and a line on what that vendor says about its work with Anthropic.

The vendor is Addepar, and it spoke to both points in Anthropic's announcement of Claude for Financial Advisors, originally published September 14, 2026. Addepar said that the world's leading investment professionals rely on its data and intelligence foundation to manage nearly $10 trillion in assets, with governance, rigor and controls built natively into its platform. It also said its collaboration with Anthropic brings its understanding of sophisticated portfolios into Claude, giving clients access to Addepar's portfolio intelligence wherever they work.

The figure is Addepar's own claim, and "nearly" belongs in the note. The Addepar connector gives advisors governed access to portfolio data, analytics and workflows across public and private markets.